**Q: Zoom Meeting SDK on Electron. Sample README gives conflicting Electron versions. Which one do I trust?**

Neither, until you have checked. The Zoom plugin for Claude (in the anthropics/knowledge-work-plugins GitHub repository) covers this in its Electron Meeting SDK troubleshooting notes. The SDK package README mentions installing Electron `33.0.0` and also says the sample app currently does not support Electron 10 or above. The notes do not pick a winner between those two statements. Their advice is to treat the sample README's version text as inconsistent and to validate your Electron version against official current compatibility guidance before rollout.